**Limiting or removing built-in tools for a Python agent**

To disable every built-in tool in the Python Claude Agent SDK, a developer passes an empty array, `[]`. To make only certain tools available, the value is a list of names such as `["Read", "Edit", "Bash"]`. To use the default Claude Code toolset, it is the preset object `{"type": "preset", "preset": "claude_code"}`. All three forms arrived in release 0.1.12, which matched the TypeScript SDK's functionality, and all go into the `tools` option of `ClaudeAgentOptions`.

```python
options = ClaudeAgentOptions(tools=[])  # no built-in tools
```